**`{/* */}` guidance comments in the MCP charter template**

The `{/* */}` comments in `.github/CHARTER_TEMPLATE.mdx`, the charter template for Model Context Protocol (MCP) working groups and interest groups, give guidance to the author. They take this form:

```
{/* */}
```

When filling in a charter, either delete these comments or leave them as written. Two hazards explain the rule: HTML comments break the MDX build, and `npm run format` corrupts a `{/* */}` comment that spans lines.